A spreadsheet export at an architecture practice is meant to list every employee's Claude cap, but most of the staff are missing. The developer made one raw HTTP call and wrote out whatever came back.

In the Spend Limits API for Claude Enterprise organizations, two list endpoints are paginated: `GET /v1/organizations/spend_limits/effective` and `GET /v1/organizations/spend_limit_increase_requests`. They use an opaque cursor, a token to hand back without interpreting it. The first request returns up to `limit` rows along with a `next_page` cursor. The client passes that value unchanged as the `page` parameter on the following request and repeats until `next_page` is `null`.

The export needs that loop around its HTTP call. The Anthropic SDK and the `ant` CLI fetch further pages on their own as results are consumed, so there `limit` sets the page size and not the total.